**On-demand compaction and model choice**

An on-demand compaction request (Claude API beta `compact-2026-09-04`) can name a supported model other than the one running the conversation. Threshold compaction differs: its summary is written by the model named in the request. The freedom to pick another model has a condition tied to preserved thinking, the feature of models such as Claude Fable 5.2 and Claude Sonnet 5.5 that binds thinking blocks to their conversation. Thinking in kept turns remains valid only if every compaction request made since it was produced ran on a model with preserved thinking.